A typo broke the first try at moving a theatre's seating-plan assistant to a new signer, so the developer ran the step again under a different name. Now an extra copy of the signer's files lives in the cluster, and nobody wants to remove the wrong one.

This is the own-CA procedure for a Claude Enterprise MCP tunnel on Helm, used when you supplied the certificate authority (CA) and its key. If repeating a step left a new CA Secret that nothing uses, remove it in the final cleanup, after an Owner has revoked the old CA. Do it in each cluster, along with the old CA's Secret whose name you recorded.

To tell them apart, read `certificates.caSecret` in `values.yaml`. The Secret it names is in use and must be kept. Keep the `mcp-tunnel` Secret as well.